**Making the MCP tunnel proxy trust an HTTPS authorization server**

The certificate authority (CA) behind an `https://` route decides which MCP tunnel proxy setting Claude Enterprise deployments need. Suppose the CA is private and was not added to the proxy's image. Put it in a bundle without removing the CAs already there, mount the bundle in the proxy's container, and point `upstream.tls.ca_file` at it. Suppose instead that the CA is public, or that you added it to the proxy's image. Then the change is `upstream.tls.include_system_cas` set to `true`, written in YAML as nested keys:

```yaml
upstream:
  tls:
    include_system_cas: true
```